Connected pages, design systems, API docs and product requirements documents supply the context that Claude gathers before it starts on a delegated task. The trigger is simple: once a team has created a task and moved it to "ready to start," a Claude session is invoked. Anthropic's case study lays out this sequence as the workflow Notion built on Claude Managed Agents.